**Fetched the verifier key set for the Access Transparency log. Do I use every key in it?**

No, filter it first. The key set for the transparency log (beta) comes from the Compliance API, so it is untrusted like any other response. For each key, base64-decode its `public_key` and take the SHA-256 of those bytes. That digest, computed by you, is the key's fingerprint.

A key stays only when both conditions hold: your verifier supports its algorithm, and its fingerprint is listed in Anthropic's Published key fingerprints table. For each key you keep, also record its dates from that table. You need them when checking signatures on checkpoints (the log's signed statements of its contents), because the required keys depend on which ones were signing on a given date.